**Q: I filtered the Claude for Government Analytics API by model and got zero rows with no error, so I guess nobody used it. What filters are there, anyway?**

Check the spelling first: a misspelled model or member ID returns no rows, not an error. The Analytics API (beta) has three filters on its `/usage` and `/cost` paths:

- `products[]`: `desktop` for Claude Desktop, `claude_code` for Claude Code, or `m365` for Claude for Microsoft 365.
- `models[]`: models named as in the response, up to 100.
- `actor_ids[]`: members, given by the `user_id` in the response, up to 100.

To get exact values, first run a request with `group_by[]=model` or `group_by[]=actor` and copy them from the rows. A filtered query then looks like this:

```text
products[]=claude_code&models[]=claude-sonnet-5-5
```